**Signeasy plugin: signing-status tools**

Signeasy, a Claude marketplace plugin for tracking contracts and their signers, includes six tools about signing status:

```
signeasy_list_pending
signeasy_list_signed
signeasy_list_expired
signeasy_pending_for_me
signeasy_pending_for_others
signeasy_get_pending_details
```

Three of the names are lists by state: pending, signed and expired. Two distinguish what is pending for the user from what is pending for others, and the last refers to details of pending items.